# Troubleshooting a Claude API agent: serialized searches and wordy runs

## Read-only searches run one at a time

**Symptom.** A coding agent performs many file searches through its bash tool, and the harness, which is your code that executes Claude's tool calls, runs them in sequence.

**Cause.** Bash lets Claude do almost anything, but every action reaches the harness as the same kind of opaque command string. The harness can't distinguish a parallel-safe `grep` from a parallel-unsafe `git push`, so it must serialize the calls.

**Fix.** Promote the searches to dedicated read-only tools such as `glob` and `grep`, and mark them parallel-safe in the harness. This follows the general rule for designing an agent's set of tools: start with bash for breadth, and promote an action once you need to gate, render, audit, or parallelize it.

## Many small tool calls and long preambles

**Symptom.** Claude issues numerous separate tool calls, introduces them at length, and writes long confirmations, which uses more tokens than you want to spend.

**What to check.** Look at the effort parameter, set through `output_config: {effort: ...}`. It controls the tradeoff between thoroughness and token efficiency.

**Fix.** Lower the effort value. Claude then makes fewer, more consolidated tool calls, trims its preamble, and confirms more tersely. If the agent is running at `max`, `medium` is often a favorable balance:

```
output_config: {effort: "medium"}
```